# How to write an agent request for Claude in plugin-dev

The AI-Assisted Agent Generation Template, part of the agent-development skill in the plugin-dev plugin (anthropics/claude-plugins-official), has you describe an agent in plain language and ask Claude to generate its configuration. It offers four tips for writing that description.

**1. Be specific in the request.** The template sets a vague request beside a specific one. The vague version:

```
"I need an agent that helps with code"
```

The specific version names the input, the language and the checks:

```
"I need an agent that reviews pull requests for type safety issues in TypeScript, checking for proper type annotations, avoiding 'any', and ensuring correct generic usage"
```

**2. Include triggering preferences.** Tell Claude when the agent should activate. If it should run without being asked, say so:

```
"Create an agent that generates tests. It should be triggered proactively after code is written, not just when explicitly requested."
```

**3. Mention project context.** State the technologies that the project uses and what follows from them for the agent:

```
"Create a code review agent. This project uses React and TypeScript, so the agent should check for React best practices and TypeScript type safety."
```

**4. Define output expectations.** Describe what the agent's answer should contain:

```
"Create an agent that analyzes performance. It should provide specific recommendations with file names and line numbers, plus estimated performance impact."
```

Once the description is written, it replaces `[YOUR DESCRIPTION]` in the generation prompt, which you send to Claude with the agent-creation-system-prompt loaded:

```
Create an agent configuration based on this request: "[YOUR DESCRIPTION]"

Return ONLY the JSON object, no other text.
```